A veteran programmer who has maintained a bank's ledger system for decades hears that AI will be used in its overhaul. He asks his manager what is left for him to decide.

Anthropic's article on COBOL modernization says planning is where human judgment becomes essential. COBOL engineers bring an understanding of regulatory requirements, business priorities, operational constraints and risk tolerance that AI cannot. The planning phase produces a detailed roadmap, and the work is divided. AI suggests prioritization based on the risks, dependencies and complexity it identified during analysis. The team reviews those recommendations and decides which components to modernize first, weighing business value, technical risk and organizational priorities. The team also defines the target architecture, code standards and integration requirements for the modernized components.